`fallbacks` is the server-side Claude API request parameter that new `claude-fable-5-2` (Claude Fable 5.2) code should include by default. Refusal fallbacks apply only when the caller opts in, and a refused request that lacks them simply stops. The parameter is in beta: it is sent on the beta messages call with the header `server-side-fallback-2026-07-01`. In the Claude Java SDK the beta messages path is `client.beta().messages()`, and the beta request builder opts in like this:

```java
.fallbacksDefault()
.addBeta(AnthropicBeta.SERVER_SIDE_FALLBACK_2026_07_01)
```